**Q: Honestly, letting an agent run at 2 a.m. with nobody watching makes me nervous. What stops it from doing too much or burning money?**

Four Claude Agent SDK options that you set. `tools` decides which tools exist for the agent, and `allowed_tools` decides which of them run unprompted. `max_turns` caps the agent loop, and `max_budget_usd` caps the spend. With all four in place, a scheduled run can misbehave only within limits you chose. The Claude Cookbook's scheduled repository reviewer, written in Python, is a worked example: it is a read-only agent that runs unattended under `permission_mode="dontAsk"` with turn and budget bounds set for a scheduler.